The AWS identity of Claude Code's self-hosted Agent Proxy is required for `aws-secretsmanager:` material or an `identity: aws_credentials` entry in the proxy's secrets file. The proxy finds it as the AWS SDK does. Sources include EKS Pod Identity, an IAM role for its service account, an ECS task role, the EC2 instance profile, and `AWS_*` environment variables set for it. Don't give the proxy's account a person's sign-in or a person's access keys. A profile that uses IAM Identity Center, `aws login`, or `credential_process` is refused.